**Q: I run a small team and I'm forever flipping between browser tabs to look things up in Planday. What would connecting Planday to Claude actually save me?**

That tab-switching is the problem the early-access Planday integration for Claude is aimed at. Its marketplace listing says it is meant to save time and streamline daily operations by bringing workforce insights directly into your workflow, so you ask Claude for what you need instead of opening another tab. The listing gives three illustrative examples: checking who is on shift next Saturday, seeing an employee's remaining annual leave balance, and verifying an employee's working-time compliance before you book their next shift.